`setup` is the component of the MCP tunnel stack in Claude Enterprise that runs with a setup token and connects to `api.anthropic.com` over TCP 443. Among the values it stores are a domain and an ID. Neither is locked in once saved: if `setup` stored the wrong domain or the wrong ID, the stored value can be corrected afterward. Anthropic's reference entry for this correction is titled "Wrong domain or ID."